Limiting which files or network resources a bundled local MCP server can reach is work for the server's own tool handlers, since the MCPB manifest provides no filesystem or network scoping. With no platform-level restriction in place, each path needs validation and each spawned process needs to appear on an allowlist. Those requirements come from build-mcpb, the skill in the anthropics/claude-plugins-official repository that covers packaging a local server with its runtime as an MCPB.